High confidence in Claude Code's involvement is the bar that code must meet before it is labeled assisted, and Anthropic describes this as a conservative calculation. The determination comes from matching a team's GitHub commits and pull requests with Claude Code session activity. This is how Claude Code contribution metrics, released in public beta on January 29, 2026, produce their contribution data.